Duplicate actions in a Zoom Meeting SDK app for Unreal are avoided by making callback, promise and event handlers idempotent, so a repeated call changes nothing beyond the first. The same app should treat reconnects and waiting-room transitions as cases with explicit handling, and it should tie each change in meeting or session state to the identity and role of the participant. This guidance is step 4 of the Meeting SDK Unreal 5-Minute Preflight Runbook, part of the partner-built Zoom plugin in Anthropic's knowledge-work-plugins repository.